# Questions and answers: tuning what a Managed Agent writes to memory

These answers follow the "Agents that remember" workshop from Code with Claude 2026. They concern memory stores, the persistent filesystem-like stores that Claude Managed Agents read and write across sessions.

**Which setting influences what the agent stores?** The memory store resource has an optional `prompt` field whose text is injected into the system prompt. It steers when to read, what to write and how to organize the store. In the workshop's words it is "the lever you'll iterate on", and attendees are invited to change it, rerun, and look for a different file structure.

**How is a store attached without the CLI?** In the Console at platform.claude.com, a user adds a memory resource during session creation and fills in Memory store, Access and Instructions. The workshop picks Read & write for Access.

**Where can the resulting structure be viewed?** Opening Memory Stores in the Console and choosing the store, which the workshop names `cwc-memory`, displays its file tree and edit timeline.

**How is one entry read from the terminal?** The `ant` CLI fetches an entry or a single version by ID, with the store ID in `$MEM`:

```bash
ant beta:memory-stores:memories retrieve \
  --memory-store-id "$MEM" --memory-id <mem_...>

ant beta:memory-stores:memory-versions retrieve \
  --memory-store-id "$MEM" --memory-version-id <memver_...>
```

Because `--view full` is the default for retrieve, the `content` field comes back populated.

**What else can the CLI do with stores?** Adding `--help` to any of three command groups shows the options. Individual entries fall under `beta:memory-stores:memories`, edit history under `beta:memory-stores:memory-versions`, and store operations (create, retrieve, update, list, delete, archive) under `beta:memory-stores`.